Practice sentences in a Spanish drill app were kept fresh by two sampling settings, `top_p` and `top_k`, that the developer tuned on an earlier Sonnet model. She is now preparing the switch to Claude Sonnet 5 and plans to copy the request over unchanged.

That request would fail. On Claude Sonnet 5, setting `temperature`, `top_p`, or `top_k` returns a 400 error, and any one of the three is enough to trigger it. The constraint is new for Sonnet-class models, so older code may well contain these parameters. All three should be removed from requests during migration.

Tone and stylistic variety on Claude Sonnet 5 are guided by instructions in the system prompt instead. The developer can describe the range she wants in words:

```text
Vary the topic, length and formality of the practice sentences.
```